Rate limit increases on the Claude API came three times in the summer of 2025. Claude Sonnet 4 got higher limits on July 17, 2025, and Claude Opus 4 on July 24, 2025. Both July changes applied immediately to customers with usage tier 1–4 rate limits, with no action needed. The third increase, on August 26, 2025, raised rate limits on the 1M token context window for Claude Sonnet 4 on the Claude API.